**Q: I come from mobile development. I expect an MCPB manifest to declare permissions that the platform enforces, the way an app store does. Where's that block?**

It doesn't exist. MCPB, the format that packages a local MCP server with its runtime into one installable file, differs from mobile app stores on exactly this point: it does not enforce permissions and it has no sandbox. The build-mcpb skill in the mcp-server-dev plugin states that `manifest.json` has no `permissions` block and that the server runs with full user privileges. Its heading on the subject reads "MCPB has no sandbox — security is on you", and it treats its `references/local-security.md` file as mandatory reading for anyone building a bundle.